"If the agent runs a bad shell command, what stands between it and our host?" asks the operations lead at a music streaming startup. The team's agent writes scripts to clean up track metadata, and they plan to run it on their own Kubernetes cluster.

Self-hosted Claude Managed Agents answers this with a sandboxed runtime. On Kubernetes, it uses either gVisor or Kata to keep the commands that agents run separated from the node's kernel, and Anthropic's recommendation is to use one of the two. The team should therefore find out whether its nodes can run gVisor or Kata and pick one. A fallback exists for nodes that support neither, which is `runc`, the standard container runtime, but there the agents' commands share the node's kernel and the separation is gone.